# Search result blocks in the Messages API and in Managed Agents

A `search_result` block is a Claude Platform content block that carries a piece of your own content together with a `source` and a `title`. It exists for retrieval-augmented generation (RAG), where Claude attributes an answer to the documents that an application retrieved. Every Claude model supports the block, so model choice places no limit on its use. The rules that do vary depend on the API that carries it.

The Messages API offers two entry points. A custom tool can return `search_result` blocks inside its tool result, which suits searches that run during the conversation. An application can also put the blocks straight into a user message, which suits content that it fetched beforehand.

Managed Agents keeps only the first entry point. The blocks are valid in tool results, for example in a `user.custom_tool_result` event, and are not accepted in a `user.message` event. Managed Agents is also stricter about the shape of the block: each one has to carry a `citations` field, and `enabled` should be `true`.

```json
{
  "type": "search_result",
  "source": "https://docs.company.com/guide",
  "title": "User Guide",
  "content": [{ "type": "text", "text": "Important documentation..." }],
  "citations": { "enabled": true }
}
```

This block works in both APIs. In the Messages API the `citations` field is optional and citations are off by default, so a block written for that API may lack the field. Such a block needs the field added before it goes into a Managed Agents tool result.